**New here. Can I send Claude a quick prompt from my terminal without writing a script or a JSON body by hand?**

You can, with `ant`, the Anthropic CLI for the Claude API. Its `messages create` command builds the request from flags:

```sh
ant messages create --model claude-opus-5-6 --max-tokens 1024 --message '{role: user, content: "Hello"}'
```

Here `--model` selects `claude-opus-5-6`, `--max-tokens` is set to 1024, and `--message` supplies one user message whose content is "Hello". The message value is written in relaxed YAML with unquoted keys, although strict JSON is accepted too. The `--message` flag is repeatable, and each use appends one more element to the array of messages. You need credentials in place first, for example an `ANTHROPIC_API_KEY` environment variable.